A solo developer of a property-maintenance assistant wants to reuse repeated prompt text, limit how hard the model works and trim long histories, and she is unsure whether one request can carry all of it. It can. The Claude Cookbook notebook "Cost Optimization on the Claude API" (August 9, 2026) combines the settings in one Python SDK call:

```python
r = client.beta.messages.create(
    model=SONNET,
    max_tokens=4096,
    system=system,
    tools=TOOLS,
    messages=messages,
    cache_control={"type": "ephemeral"},
    thinking={"type": "adaptive"},
    output_config={"effort": "medium"},
    betas=betas,
    context_management={"edits": edits},
)
```

The top-level `cache_control` turns on prompt caching, `thinking` selects adaptive thinking, and `output_config` sets medium effort. `SONNET` holds the notebook's Sonnet model name. Context management is in beta: for context editing, `betas` is `["context-management-2025-06-27"]` and `edits` lists edits such as `{"type": "clear_tool_uses_20250919"}`.